Vendor AI governance and impact assessment house style are two sections of the practice profile in the `ai-governance-legal` plugin from Anthropic's claude-for-legal repository. The first holds the positions in a team's vendor AI playbook, including training-on-data, liability and model-change notice. The second sets how an AI impact assessment (AIA) is presented: its section order, its risk scoring format and its stakeholder framing.